**Q: I've always treated Python type hints as decoration for my editor. Is there any point in adding them to the parameters of an MCP tool?**

There is, because in version 1 of the MCP Python SDK (`"mcp[cli]<2"`), type hints on tool parameters provide automatic parameter validation. You write the hint alongside the parameter's `Field` description. Below, `mcp` is a `FastMCP` server and `docs` is a dictionary of document IDs and content:

```python
from pydantic import Field

@mcp.tool(
    name="read_doc_contents",
    description="Read the contents of a document and return it as a string."
)
def read_document(
    doc_id: str = Field(description="Id of the document to read")
):
    if doc_id not in docs:
        raise ValueError(f"Doc with id {doc_id} not found")

    return docs[doc_id]
```

The `str` hint supplies the validation for `doc_id`. Whether that ID actually exists in `docs` is checked separately by the function's own code.